# Worked example: reading a dashboard's saved query results

An engineer wants to see the saved query results in a Claude Data dashboard (`claude_dashboards`) and uses the Claude Compliance API's Download Code Artifact Content endpoint. Its basic call passes the Compliance API key as a Bearer token:

```bash
curl https://api.anthropic.com/v1/compliance/apps/code/artifacts/$ARTIFACT_ID/content \
    -H 'anthropic-version: 2026-10-21' \
    -H "Authorization: Bearer $ANTHROPIC_COMPLIANCE_API_KEY"
```

Here `anthropic-version` is set to `2026-10-21`. The endpoint's other listed header, `x-api-key`, is an optional string, and this call does not send it. The engineer appends `?multi_file_format=zip` to the URL, quotes it, and confirms that the file name in `Content-Disposition` ends in `.zip`.

Inside the archive is `files/_data.jsonl`, which holds the dashboard's page, its queries, the rows that editors saved and saved query results, one JSON object per line. Three points shape how the engineer reads it.

First, the rows in saved query results were fetched with one member's access to a data source. They reflect what that member's access returned.

Second, records can identify people. This holds for a Claude Motion film (`claude_motion`) download too, since its archive uses the same file.

Third, the file is not the entire contents of the dashboard. Saved results that belong to other organizations are excluded, and so are each person's private content and any collection the app does not export.

Before drawing conclusions, the engineer checks for truncation. The file is cut short at 30 MiB, at about 10,000 records or after a time limit (limits that can change), with a `200` status regardless, and saved query results are cut first. When records may be missing, the file is named `files/_data.partial.jsonl` and the `end` line's `whole` is `false`.